Producing an audio episode with synthesized narration and getting it onto Spotify is the job of one plugin in the Claude plugin marketplace on claude.com. Its listing describes the episodes as polished, with narration generated by text-to-speech (TTS), along with rich timelines and cover images. The step of saving to Spotify is handled by the `save-to-spotify` command-line tool, or CLI. The plugin that does this work is called Save to Spotify.